Knitting patterns written in prose are converted into row-by-row charts by a craft app built on Claude. Its developer edits the prompt daily and keeps whichever version "feels" better, with no rule for when to undo an edit.

Eval hill-climbing supplies that rule. The workflow improves a Claude-powered app one change per round against a fixed eval. Cases are split into train, whose failures an analyzer reads to propose changes, and test, which measures the real result. After each round she compares how both moved:

- Train up, test flat: the change overfit to the cases the analyzer read. Revert it.
- The round regresses on train too: revert before the next round instead of stacking more changes on it.
- Train down, test up: at low rep counts (few repeated runs per case) this is treated as noise. Keep the change only if a second run repeats the pattern.